Each of the Opus, Sonnet and Haiku families has a dividing line for how the Claude API treats thinking from past turns. Before the line, old thinking blocks are removed from the conversation history automatically. From the line on, they stay by default and occupy the context window. For Opus the line is Claude Opus 4.5, and for Sonnet it is Claude Sonnet 4.6. For Haiku, stripping applies through Claude Haiku 4.5, and Claude Haiku 5.5 keeps the blocks.